**Since Claude is Anthropic's model, doesn't my Anthropic agreement govern every model call from self-hosted Claude Managed Agents, whichever platform serves it?**

No. The terms and retention settings follow the inference provider, the service that answers the server's model calls:

- **Claude API:** your organization's data retention agreement and settings with Anthropic.
- **Amazon Bedrock, or Claude Models on Google Cloud (Google managed):** your organization's agreement with that cloud provider, including its data retention terms.
- **Microsoft Foundry:** Anthropic's data use terms under both hosting options, with Microsoft's terms also applying to your use of Foundry.

One exception cuts across all of them. Some models have a data retention requirement of their own, and it applies wherever those models are offered.